Minor and patch upgrades of the Anthropic C# SDK leave the Claude API version unchanged. These are upgrades that raise the second or third number of the `Anthropic` package version while the first, the major version, stays put. Requests keep using the API version that was current when that major version was released. An unchanged API version does not guarantee an unchanged library, however: certain backward-incompatible SDK changes, such as changes to technically public internals not meant for external use, may still arrive in a minor version.